**Q: Our company already buys through Microsoft. If we use Claude in Microsoft Foundry, billing runs through Azure, right?**

Yes. Claude models are generally available in Microsoft Foundry, and teams can access them there through their existing Microsoft relationship. Azure handles three things in this arrangement: billing, authentication and commitment retirement. That description comes from the claude.com page for the on-demand webinar "Claude in Microsoft Foundry: Building agents for production," which is meant for developers and architects who are ready to move a Claude-powered agent into production on Azure.